A developer at a small research firm maintains an agent that fields the same kinds of questions every week about a stack of reports that barely changes. She wants a worked pattern for doing the reading one time.

The knowledge-wiki quickstart, titled "Knowledge wiki with a dynamic workflow", is a tutorial for developers in that position. It lives in `managed-agents/knowledge-wiki` of the anthropics/claude-quickstarts GitHub repository. It reads a document corpus once into a knowledge wiki and then answers questions from that wiki. The wiki is plain markdown kept in a memory store of Claude Managed Agents, the agents that Anthropic runs with server-side sessions and sandboxed tools. She is meant to run the tutorial top to bottom once on its worked example and then point it at her own corpus.